**Core repricing principle of the tres-asc845-swap-reprice-skill**

The tres-asc845-swap-reprice-skill, in the TRES Finance plugin for Claude Code, works on each parent transaction by calculating the difference between total outflow fiat (the value of assets surrendered) and total inflow fiat (the value of assets received). It distributes that difference across the inflows in proportion to their token amounts. The original pricing stays in place as a base, and the adjustment is the minimum needed to make the two sides agree.